`workspace_id` is an optional filter on `client.organization.api_keys.list`, and omitting it changes which kinds of key the Claude Admin API returns. Without it, the list includes every Developer API key that the calling credential can list, organization-scoped keys among them. With any value, keys scoped to the organization are left out. The default workspace's ID gets no special treatment: it returns only keys scoped to the default workspace. The Python SDK call below is the unfiltered form.

```python
client = anthropic.Anthropic()

api_keys = client.organization.api_keys.list(limit=10)

for api_key in api_keys:
    print(f"{api_key.id}: {api_key.name} ({api_key.status})")
```